Valuation Analysis occupies pages 32-34 in the report template of the initiating-coverage skill, part of the equity-research plugin in Anthropic's anthropics/financial-services repository. It opens with a Valuation Methodology Summary table covering three methods. Discounted cash flow (DCF) analysis carries a weight of 50%, trading comparables 30% and precedent transactions 20%. Each method has an implied value range and a weighted value, and the bottom row combines them into a weighted average price target.